**Restoring a plugin's pre-approved tools on a self-hosted runner**

If a Claude Code session warns that a plugin's pre-approved tools have turned off, recovery takes two steps: update or reinstall the plugin on the runner's host, and restart the runner. This can happen to some plugins, not all, because of a change that version 2.1.361 made on January 6, 2027. The sessions affected are those with a copied config folder, as on self-hosted runners.